**What's Cogent's view on how AI has changed attack versus defense?**

Geng Sng, CTO of the cybersecurity startup Cogent, argues that attackers have gained the advantage in speed. In the Cogent case study on claude.com he said: "AI has shifted the balance of power in cybersecurity." He continued: "Attackers now automate most of the attack lifecycle, compressing what once took weeks into hours. Meanwhile, defenders still rely on fragmented tools and manual coordination." The case study adds that Cogent's founders wanted a system able to do the follow-up work on vulnerabilities continuously and at machine speed, across the full vulnerability lifecycle.